**New to prompt caching with Claude. My opening call in Python shows nothing read from cache and no diagnostics. Did I set it up wrong?**

```python
response = client.beta.messages.create(
    model="claude-opus-5-6",
    max_tokens=1024,
    cache_control={"type": "ephemeral"},
    system=SYSTEM,
    messages=messages,
    diagnostics={"previous_message_id": None},
)
```

Your setup is fine. Passing `None` (`previous_message_id: null` in JSON) opts the first turn into Claude API cache diagnostics without a prior response to compare against. On that turn the response's `diagnostics` field is always `null`. `usage.cache_read_input_tokens` is normally zero too, because the prompt cache is being written rather than read. There is nothing to troubleshoot. Save `response.id` and send it as `previous_message_id` on the second turn, where a comparison becomes possible.